"Regex → Intent" is one of the common migration patterns in the plugin-dev toolkit's hook migration guide for Claude Code (anthropics/claude-plugins-official). A regular expression in a command hook's bash script is replaced by a statement of its purpose, given to an LLM through a prompt hook. The guide's case concerns credential files.

Before:

```bash
if [[ "$file" =~ \.(env|secret|key|token)$ ]]; then
  echo "Credential file" >&2
  exit 2
fi
```

After:

```
"Verify not writing to credential files (.env, secrets, keys, tokens)"
```